The managing partner of a small consultancy wants everyone to stop handing tasks to Claude until a training day next month. So far he has relied on an all-staff email asking people to hold off, and some have missed it.

A single setting disables Claude Cowork for all users of a Team or Enterprise organization:

1. Log in to the organization as an Owner or Primary Owner.
2. Go to Organization settings > Cowork (claude.ai/admin-settings/cowork).
3. Find the **Enable for your organization** toggle under **Cowork**.
4. Turn it off.

This toggle decides whether Cowork is available at all. Whether sessions can run in the cloud, meaning on Anthropic's infrastructure instead of members' machines, is a separate control. To stop all Cowork use, the partner needs **Enable for your organization**, not the cloud control.